"It tells me things any textbook would," complains Rafael, a plant pathologist who asked Claude how AI might improve his work and got broad suggestions that could apply to anyone.

His prompt said nothing about who he is or what he studies. AIs such as Claude tend to give generic answers unless they have context about the user's work. Context means everything Claude reads before replying: the message, the rest of the chat and any attached files. The Claude Academy course AI Fluency for Scientists (beta) treats giving the AI the right context as a key AI fluency skill.

Rafael's fix is to open with his role and research area, following the pattern "I'm a [your role] and my work focuses on [your research area]." He should give enough for Claude to judge relevance, but not so much that it biases the answer.